**Halfway through switching our Claude API integration to Claude Opus 5.6, we hit a problem that we can't sort out. We've been going back and forth on it all afternoon. Who can we ask?**

Contact Anthropic support. That option is open to developers who encounter any issues while migrating to a newer Claude model, whether the target is Claude Opus 5.6, Claude Sonnet 5.6, Claude Haiku 5.5, Claude Fable 5.2 or Claude Mythos 5.2.

The Claude Platform documentation also has self-serve references. The Claude Opus 5.6 migration guide addresses moving to that model from previous Claude versions. For detailed specifications there is the API overview, and API updates appear in the Claude Platform release notes.